`scvi.model.SCVI` is the class instantiated in the training step of the sysVI workflow in the scvi-tools skill of Anthropic's bio-research plugin. After the AnnData object `adata` has been set up with system as a covariate, the model is created with `n_latent=30`, `n_layers=2` and `gene_likelihood="nb"`. Training then runs with `max_epochs=300`.

```python
model = scvi.model.SCVI(
    adata,
    n_latent=30,
    n_layers=2,
    gene_likelihood="nb"
)

model.train(max_epochs=300)
```